A few options, one recommendation, and no more conversational turns than the request calls for: this is the target set for the shopping agent in Anthropic's commerce-agents repository when a customer describes a need. The number of turns is not fixed, since the aim is the fewest that the request allows. The target opens the instructions of the agent's `search-discovery` skill.